**What an operations repository should remember about self-hosted Claude Managed Agents**

Several routine tasks depend on facts that are easy to lose between operators. An operations repository is a reasonable home for them.

**The settings, without the secrets.** A server's settings fit in one YAML file. Credentials never belong in that file, because the server reads them from environment variables or from the identity that the cloud attaches to the host.

**On Kubernetes, the installed release.** A settings change is applied from the top directory of the installed release's archive:

```bash
helm upgrade cma-server kubernetes/server/chart --namespace cma-server --wait
```

Record which release that is, so that nobody reaches for the latest download. With neither `image.tag` nor `image.reference` in the values, the chart brings its own release's image. A newer archive can then upgrade the servers and the database with no backup taken, though an upgrade calls for one.

**On Kubernetes, the full argument list.** The command above is incomplete as printed. It needs each values file and each `--set` value that the servers use, since Helm can drop anything missing from the invocation.

**On Docker Compose, local edits to `docker-compose.yml`.** An upgrade replaces this file. Keep a list of the names added under `environment:` and the lines added to `x-server-mounts`, and repeat them in the new release's file before its stack starts. A typical recorded mount is:

```yaml
- ./gcp-key.json:/etc/cma-server/gcp-key.json:ro
```

Note two details next to it. The credential file itself sits beside `docker-compose.yml`. The path after the first colon is the file's location in the container, and it's the value given to the variable in `.env` or to the setting that names the file.